**SEP-2243: status and authority**

SEP-2243, titled "HTTP Header Standardization for Streamable HTTP Transport", is a Standards Track proposal for the Model Context Protocol (MCP). The MCP Transports Working Group is its author, and it was created on 2026-02-04. Its status is Final. The text is preserved as a historical record of the design as it was accepted, so any protocol change made after finalization does not appear in it. For authoritative requirements, an implementer consults the current MCP specification and its changelog.